A compromised agent whose network access is unrestricted could send sensitive files, SSH keys for instance, off the machine. One whose filesystem access is unrestricted could easily break out of its sandbox and reach the network anyway. Anthropic cited these two failures in October 2025 to explain why either boundary alone falls short. Its position is that a sandbox is effective only with filesystem isolation and network isolation combined, which is how sandboxing works in Claude Code.